**Giving each AI agent its own identity and access**

A platform engineer at a logistics company has a dozen AI agents running. She tracks which agent may use which tool in a spreadsheet, and when something odd happens she can't tell which agent did it.

Willow, a third-party platform, addresses this gap. It assigns an identity to every AI agent and grants permissioned access to the right tools and skills. It also keeps a full audit trail, meaning a record of activity that can be reviewed later.

Willow connects to Claude through the Claude Compliance API, which is available to Claude Enterprise plans and Claude Platform customers. On Claude Enterprise, the Primary Owner first enables the Compliance API under Organization settings > API. An access key is created on that same page, and the engineer then follows the Willow setup guide to connect.